**Barnase–barstar (PDB 1BRS) as the ceiling control**

PDB 1BRS, the barnase–barstar complex, provides the "ceiling" control in the PD-L1 reference panel of binder-gauntlet, the binder design skill in anthropics/life-sciences. For this role both chains of the entry are used, barstar together with barnase. The pairing is on a different target from PD-L1. The same entry also supplies a barstar chain alone as the panel's folded, unrelated negative control.